`updated_at` on an Anthropic telemetry destination is the time of the last change to the destination's configuration or state, as returned by the Anthropic Terraform provider's `anthropic_beta_telemetry_destinations` data source. Changes to `delivery_health` don't change it. An update that sets a header value always changes it, even when the value is the same as before. Adding or removing a single workspace on the destination's list leaves it alone, while an update that changes the list does change it.